A service account sends its first request to Claude Models on Google Cloud (Anthropic managed) and gets a permission error. Timing may be the cause, as fresh role grants and freshly enabled services take a moment to apply. Otherwise, confirm that `claude.googleapis.com` is enabled on the project, and that the caller holds `roles/claude.admin` or `roles/claude.user` there. This command grants the latter:

```bash
gcloud projects add-iam-policy-binding my-project-id \
  --member="serviceAccount:my-app@my-project-id.iam.gserviceaccount.com" \
  --role="roles/claude.user"
```